One request is enough to moderate a whole batch of user messages with the Claude API. The prompt carries two inputs together: the list of messages under evaluation and the content categories considered unsafe. With the Python SDK, that prompt, stored as `assessment_prompt`, goes out in a single call:

```python
response = client.messages.create(
    model="claude-haiku-4-5-20251001",
    max_tokens=2048,
    messages=[{"role": "user", "content": assessment_prompt}],
)
```

Anthropic's content moderation example wraps this step in a function named `batch_moderate_messages`, which takes the arguments `messages` and `unsafe_categories`.